Knitting charts are grids of hundreds of tiny symbols, and a weekend hackathon team wants Claude Fable 5.1 to answer questions about them row by row. They agree the model needs a way to request a close-up of part of a chart. With one day left, nobody wants to guess at how that tool should be defined.

A working definition already exists in the crop tool recipe at https://platform.claude.com/cookbook/multimodal-crop-tool, and the team can start from it. An image-cropping tool returns a chosen region of the image, cropped and enlarged, which lets Claude Fable 5.1 examine specific details in more depth. It is the option for builders who find a container too much overhead. If the project outlives the weekend, the full benefit comes from running the model as an agent with a container of raw images and libraries such as PIL and OpenCV.